Race organizers for a mountain ultramarathon send runners a conditions bulletin each morning, drafted by Claude. The drafts come out chattier than they want, and their developer goes looking for a numeric dial that will calm the wording down.

With the Claude Messages API, output is steered through prompting. The `temperature`, `top_p` and `top_k` parameters should stay out of the request. Sending any of them returns a 400 error on every model starting with API version `2026-10-21`, and on earlier versions Claude 4.7 and later models and Claude Mythos Preview can return that error.

The developer therefore states the wanted tone in words, using the Python SDK:

```python
message = anthropic.Anthropic().messages.create(
    model="claude-opus-5-6",
    max_tokens=1024,
    messages=[{
        "role": "user",
        "content": "Write a trail bulletin in three plain sentences, no jokes. Conditions: fog above the treeline, mud near the river.",
    }],
)
```